An agent with 150 finished sessions cannot have all of them reviewed in a single memory-curation job in Claude Managed Agents, because one job takes at most 100 and needs at least 1. The transcripts chosen are searched for patterns and insights, which end up in the new output memory store. That job is called a dream (research preview on the Claude API), and the chosen sessions go in the `session_ids` array of its `sessions` input, shown here in Python:

```python
{"type": "sessions", "session_ids": [session_a, session_b]}
```